**Troubleshooting: the Admin API refuses an External Storage registration**

This entry covers failed attempts to register an Amazon S3 bucket for customer-owned storage in Enterprise Frontier Safeguards (EFS), a beta feature. The registration creates an External Storage, Anthropic's record of your bucket.

*Finding the error code.* When the API refuses a request, the SDK call fails, and in the Python, TypeScript, C#, Go, Java, PHP and Ruby SDKs the error's text contains the entire response body. Search it for `error.details.error_code`. Rust differs: the body isn't in the error's text, so call `error_code()` on the API error.

*The request returns 401.* These requests use an access token with the `org:admin` scope, from an account with the admin role. Such tokens are short-lived, and the fix is to get a new one.

*The SDK isn't sending your token.* Check whether `ANTHROPIC_API_KEY` is set alongside `ANTHROPIC_AUTH_TOKEN`. With both defined, the API key is what the SDK sends. Unset it and leave the token variable in place.

*The code is `organization_not_eligible`.* Customer-owned storage isn't available to your organization.

*The response says to contact your Anthropic account team.* Your organization is able to make these requests, but Anthropic hasn't approved it to use customer-owned storage. Contact the account team as directed.

*The bucket is already registered.* Anthropic refuses to register the same bucket twice. List your External Storage to locate the record that already exists:

```
GET /v1/organizations/external_storage
```

These are common causes, and a registration can fail for other reasons too.